A finance manager is setting up the master slide for a quarterly report. He has a dark color and a pale color in front of him and has to decide which one fills the slide and which one the words get.

He is following Ocean Depths, a theme from the theme-factory skill in Anthropic's anthropics/skills repository, and the theme assigns both roles. Deep Navy, hex code `#1a2332`, is the primary background color. Cream, hex code `#f1faee`, is for text and for light backgrounds.

So he fills the master slide with `#1a2332` and sets the text to `#f1faee`, which gives cream lettering on navy. Cream's second role matters when he reaches a page that needs a pale backdrop: Ocean Depths uses the same `#f1faee` for light backgrounds, while Deep Navy remains the main one.